**Product-focused tools of the Commerce Layer Metrics MCP server**

The Commerce Layer Metrics MCP server, listed in the Claude marketplace, includes several tools that concern products. Among them are:

- `fbt`
- `frequently-bought-together-products`
- `best-selling-products-by-market`
- `customers_that_bought_a_specific_product`
- `last-carts-with-a-specific-product-from-a-specific-market`
- `number-of-products-per-order-by-country`

Like the server's other tools, they interact with the Commerce Layer Metrics API. The name `customers_that_bought_a_specific_product` is written with underscores, while the other multi-word names here use hyphens.